"One capability per case" is a conditional check in Claude Platform's eval health checklist: it applies when diagnosis matters. A case in an evaluation suite (an eval) that requires retrieval and reasoning and formatting together shows 0 as soon as any one of them breaks. Such combined cases are fine when only a headline number is wanted. They should be flagged when the user wants to know why variants differ.